**Limits a workspace inherits from its organization**

When a workspace has no override stored for a limiter type such as `requests_per_minute`, the organization's value applies to it. The `anthropic_workspace_rate_limits` data source in Anthropic's Terraform provider leaves these inherited limits out by default and returns them only if the optional boolean `include_inherited` is set to `true`. An inherited limit is then identified by the attribute `items.limits.source.organization`, which is always `organization`.

```hcl
data "anthropic_workspace_rate_limits" "with_org_values" {
  workspace_id      = var.workspace_id
  include_inherited = true
}

output "organization_marker" {
  value = data.anthropic_workspace_rate_limits.with_org_values.items[0].limits[0].source.organization
}
```